**Q: One of our agent credentials has disappeared from its vault on the Claude API platform. Is there a record anywhere of it being removed?**

Check the Compliance API activity feed at `GET /v1/compliance/activities`. When a vault credential is permanently deleted on the API platform, the feed records an activity of type `platform_vault_credential_deleted`. A vault is a workspace-scoped container that stores the credentials agents use to access external tools.

The activity names the deleted credential in `credential_id` (for example "vcrd_01HX...") and the vault it belonged to in `vault_id` (for example "vlt_01HX..."). It can also include `workspace_id`, which is optional and may be null. To narrow the feed to these deletions, filter by type:

```
GET /v1/compliance/activities?activity_types[]=platform_vault_credential_deleted
```

Match your missing credential against `credential_id`, and read `actor` to see who performed the deletion.